A dashboard for a menu-description service shows a green tile: all of last week's requests for restaurant chains succeeded, on both Amazon Bedrock and Vertex AI. The developer reads this as proof that per-customer tagging works. Later someone notices a placeholder from a test fixture in the field that holds one chain's ID.

The tags are user profile IDs, the `uprof_` values that attribute Claude requests to an end customer. On Bedrock and Vertex AI, a request that succeeds is no evidence that its ID corresponds to a real profile, so the green tile says nothing about attribution.

The dependable value is the ID that `POST /v1/user_profiles` returned, stored on the customer record. Those profiles are created in a Claude API organization or one on Claude Platform on AWS, with the AWS account or Google Cloud project linked before IDs are sent.